Claude in Chrome, the extension that lets Claude read, click and navigate websites, sends no automatic notification to users when an owner enables it for an Enterprise organization. Because of this, an owner who turns on **Enable for your team** in Organization settings > Claude in Chrome may want to announce the extension's availability through the organization's internal channels.